**Q: I've always assumed `{ "tools": [...] }` is a valid result for `tools/list`. Is anything else mandatory in MCP 2026-07-28?**

Yes, three more fields. The Model Context Protocol (MCP) 2026-07-28 schema defines the result of `tools/list` as `ListToolsResult`:

```typescript
interface ListToolsResult {
  _meta?: ResultMetaObject;
  resultType: string;
  nextCursor?: string;
  ttlMs: number;
  cacheScope: "public" | "private";
  tools: Tool[];
  [key: string]: unknown;
}
```

Four fields are required: `resultType` (a string), `ttlMs` (a number), `cacheScope` (either `"public"` or `"private"`) and `tools` (an array of `Tool` definitions). Two are optional: `_meta`, a `ResultMetaObject`, and `nextCursor`, a string used for pagination. The last line of the interface permits additional keys beyond the named ones. An object containing only `tools` is therefore missing `resultType`, `ttlMs` and `cacheScope`.